**Q: Can I share one user profile across all customers applying for ZDR, and do I need to set anything special on it?**

A: No sharing: on the Claude API, each end customer applying to Anthropic for zero data retention (ZDR) gets a user profile of its own. The profile's `access_type` must be `application`. That's the default, so you get it unless you set something else. The name varies by SDK: `accessType` in Java and PHP, `AccessType` in C# and Go, and `--access-type` in the CLI. Creating the profile isn't the end of it. You also attribute every request you send for that end customer with its user profile's ID.